**New here: who exactly is the test split hidden from?**

*People keep saying the held-out set must stay held out during a Claude API eval hillclimb. Hidden from me? From the grader? I can't tell what it means for the custom HTML results page.*

It is hidden from the session that proposes changes, meaning the agent session that decides what to try in each round of the hillclimb. That session must not see held-out content, which is the content of the test-split cases. Two consequences follow for an extra results page built beyond `report.html`. First, the rule limits what the page may show, because the proposing session opens the page to check it. Second, whatever the page does show about a test case must not feed the next change.